**Am I right that whatever an agent remembers in Claude Managed Agents can be exported and managed by me, outside of the agent's own sessions?**

Yes. The built-in memory for Claude Managed Agents, which Anthropic released in public beta, stores memories as files. That format is what makes them portable: developers can export the files and manage them independently via the API. Anthropic presents this as a way for developers to keep full control over what their agents retain. Changes to those memories are also tracked in a detailed audit log, which shows the agent and session that each memory came from.